At most 80% of earnings before tax (EBT) may be offset by net operating losses (NOL) under this audit check, which cites the post-2017 federal limitation. Related tests confirm that a new business opens Year 1 with no NOL, that the balance grows only when EBT is negative, and that it never drops below zero, since no more can be used than is available. The schedule's deferred tax asset must equal the one on the balance sheet, and zero or negative taxable income means no tax expense. They form check category 6c of Anthropic's 3-statement-model skill.